Priya, a frontend developer, installs a Claude Code plugin and answers a few setup questions in a dialog. She then opens her settings file, planning to type the same answers in by hand so that they are saved somewhere.

That step is unnecessary. When a plugin declares a `userConfig` configuration dialog and a user fills it in, Claude Code writes the non-sensitive answers to the `pluginConfigs` key in user settings, which is `~/.claude/settings.json`. The answers are keyed by plugin ID, such as `deployer@acme-tools`, so each plugin has its own entry. Priya can open the file and find her answers already there. Options that are sensitive don't appear under `pluginConfigs`, because Claude Code stores those in the macOS Keychain or in `~/.claude/.credentials.json` instead.